Apify provides structured data from websites, according to its listing in the Claude marketplace. The listing names five kinds of sites as examples: social media, e-commerce, search engines, maps and travel sites. It does not stop at those five, and adds that the data can come from "any other website" as well.